**Troubleshooting: Claude makes independent tool calls one at a time (Amazon Bedrock)**

**Symptom.** A user asks for two things that have nothing to do with each other, such as two date calculations. The message log shows Claude requesting one tool call, and only afterward requesting the second.

**Is this a hard limit?** No. Running multiple tools at once is something Claude supports natively. One assistant message can hold more than one tool use part, where a tool use part is Claude's request for a single tool call.

**Cause.** According to the Claude Academy course "Claude with Amazon Bedrock", some Claude versions take less advantage of that ability than you might wish. The course does not say which versions. Instead of issuing independent calls simultaneously, they often issue them sequentially, which is the less efficient path.

**Fix.** Define a batch tool, meaning a tool of your own whose purpose is to invoke multiple other tools simultaneously. Having it available makes Claude much more likely to put multiple tool calls into a single message. You implement it as you would any other tool:

1. Write a tool specification. The course names the tool `batch_tool`.
2. Write a function that handles the call when Claude uses the tool.

**How to check the fix.** Send the same two-calculation query again and read the message log. Where two separate tool calls appeared before, you should see a single call to `batch_tool`, with both date calculations inside it as sub-invocations.